**New channel or connected workspace: which Terraform resource applies?**

Bringing a fresh Slack channel into Claude Tag is a job Terraform can do, with `anthropic_beta_claude_tag_slack_channel`, which also manages the channel's settings. Workspaces start from a different point: one is already set up, perhaps because an organization owner connected it, and Terraform manages its settings through `anthropic_beta_claude_tag_slack_workspace`. Whenever the channel or workspace was set up beforehand, the first apply irreversibly clears any stored setting you left out of `settings`. Claude Tag's API is in beta and serves only Claude Enterprise organizations.